**Q: I figured a sandbox pod stays around like a normal queue consumer and loops for more jobs. Can one pod process several work items under `cma-dispatcher`?**

A: No, each pod gets one. `cma-dispatcher`, the component in anthropics/anthropic-cli that hands CMA work items to Kubernetes Agent Sandbox pods, never gives another item to a pod that has already collected one. Such a pod's `worker` container is either still running that item or has exited without running another. A new item for the session is left for the pod that follows the suspend: suspending the Sandbox deletes the old pod and keeps the volume, and the pod that comes up when the Sandbox resumes is the one that collects the new item.